To make a Claude Code session discard messages from your other sessions in a way that no other settings source can undo, place the refusal in `.claude/settings.local.json`, where it wins over every other source. The same value written in the project's `.claude/settings.json` or in your user settings is weaker, because the `--settings` flag and other sources can override it. The key is `crossSessionInbound` and the value is `refuse`; Claude Code then throws away the incoming cross-session messages covered by that setting.

```json
{
  "crossSessionInbound": "refuse"
}
```